The infrastructure lead at a game studio is writing a runbook to shut down the link between Claude and the studio's internal build tracker. The link is deployed on two Kubernetes clusters and one standalone host, and he needs to know who does what and in which order.

Removing an MCP tunnel in Claude Enterprise has four steps, and each must finish before the next begins:

1. Remove the connectors.
2. Stop the tunnel stack.
3. Archive the tunnel.
4. Delete the stored credentials.

The work is split between two roles. An Owner or Primary Owner handles the parts in claude.ai, and the lead runs the commands. He has to run them on every install of the stack, so all three deployments are covered, each with that install's own cluster context, name, and directory.